How you split an `application/octet-stream` body from the beta Access Transparency transparency log depends on which Compliance API path produced it. Reading a big-endian `uint16` length, then that leaf entry, then the next length, fits an entry bundle from `GET /v1/compliance/transparency_log/tile/entries/{index}`. Cutting the body into 32-byte SHA-256 values fits the other resource, the one tlog-tiles clients use to calculate proofs on their own: a hash tile from `GET /v1/compliance/transparency_log/tile/{level}/{index}`. Both layouts follow tlog-tiles.